**16 at a time, 1,000 in total**

A script that plans 100 subagents in Claude Code does not get 100 running simultaneously. At most 16 are active at any moment (a machine with few CPU cores gets fewer), while the remainder wait in line for an open slot. The ceiling for one complete run is 1,000 agents. Both figures describe the runtime behind dynamic workflows, the Claude Code feature in which Claude writes a JavaScript script and the Workflow tool's runtime executes it in the background.